**Q: How do I stop employees from signing in to the Claude add-in for Word or Excel with personal plans, and is the block airtight?**

Use tenant restrictions, a network-level access control with a list of allowed organizations. They block personal plans and organizations that you don't allow from the Claude for Microsoft 365 add-in. Put your own organization's ID in the allowed list. You find it on the Connection page under Desktop 3P, as the "Value" under "Desktop sign-in".

The block isn't airtight. Tenant restrictions need a proxy with TLS inspection, and they cover only traffic that passes through that proxy. A member can still authorize the sign-in from a device or network that doesn't use it, such as a phone or a home network.